A product can run Claude Fable 5.1 autonomously and still require it to halt for certain confirmations. The method is to name those confirmations in one extra sentence and insert it after the opening sentence that says the user is not watching. That opening belongs to Anthropic's autonomy block for system prompts. Unmodified, the block allows a stop only when an action is destructive or the scope really changes in a way the user must decide, and it directs the model to go ahead unasked with reversible steps implied by the original request.